# Design note: a shared base type for tool blocks

**Context.** Our client builds request bodies for the beta Create a Message endpoint of the Claude API (`POST /v1/messages`). We want as few internal types as possible for tool-related content blocks.

**Decision 1: one envelope for server tool results.** Several result blocks share an outer shape: required `content`, required `tool_use_id` and optional `cache_control`. Each subtype supplies its own union for `content`.

- For `web_fetch_tool_result`, the union is `web_fetch_result` or `web_fetch_tool_result_error`, and the latter has an `error_code`.
- For `advisor_tool_result`, the union is `advisor_result` (`text`), `advisor_redacted_result` (`encrypted_content`) or `advisor_tool_result_error`. The first two also allow `stop_reason`.
- For `text_editor_code_execution_tool_result`, the union is an error, a view result, a string-replace result or a create result. The create result is typed `text_editor_code_execution_create_result` and has the boolean `is_file_update`.

**Decision 2: `caller` stays out of the base.** The `web_search_tool_result` and `web_fetch_tool_result` blocks accept an optional `caller`, which describes where the tool invocation came from and is a `BetaDirectCaller`, a `BetaServerToolCaller` or a `BetaServerToolCaller20260120`. The advisor and text editor result blocks define no such field, so we add it only to the two web subtypes.

**Decision 3: `mcp_tool_use` is a separate type.** This block represents a tool use on an MCP server, and it does not fit the result envelope. It has no `content` or `tool_use_id`. Its required fields are `id`, `input` (a map), `name` and `server_name`, which is the name of the MCP server. Optional `cache_control` is the one envelope field that it shares.

```json
{
  "type": "mcp_tool_use",
  "id": "example_id",
  "name": "list_tickets",
  "server_name": "helpdesk",
  "input": {"status": "open"}
}
```